An engineer at a small fitness studio is adding live group classes to the studio's Next.js site. Before writing the video page, he needs to make sure that the calling library runs in members' browsers and not on the server.

The framework-integrations guide in the Zoom plugin (a partner-built plugin in Anthropic's knowledge-work-plugins repository) says the Zoom Video SDK for web must run client-side, and it gives Next.js apps two ways to do that. One is the `'use client'` directive. The other is `dynamic(..., { ssr: false })`, which loads the component with server-side rendering turned off.

The guide's App Router example takes the first route, placing the directive above the imports:

```tsx
// app/video/page.tsx
'use client';

import { useEffect, useState, useRef } from 'react';
import ZoomVideo, { VideoClient, Stream, VideoQuality } from '@zoom/videosdk';
```

Either option meets the client-side requirement for his page.